One codebase deployed across the Claude API, both Amazon Bedrock listings (plain and bedrock-runtime), Claude Platform on AWS, Google Cloud (Google managed) and Microsoft Foundry hosted on Anthropic or Azure needs a model common to all of them. For keep-tail compaction, the beta that retains recent turns verbatim behind a summary, the overlap is six models. Three are Opus models (Claude Opus 5.5, Opus 5 and Opus 4.8), two are Sonnet models (Claude Sonnet 5.5 and Sonnet 5), and the sixth is Claude Haiku 5.5.